**Must I add another HTTP library to my Python service for the Linked billing OAuth calls? I already have the Anthropic SDK installed.**

What you have is enough, though the SDK client won't make these calls. No Anthropic SDK covers `auth.claude.com`, so Linked billing (Claude Platform OAuth beta) steps such as the pushed authorization request and the code exchange go over plain HTTP. In Python, use `httpx2`, which comes with the Anthropic SDK:

```python
import httpx2  # comes with the Anthropic SDK

response = httpx2.post(
    "https://auth.claude.com/v1/oauth/par",
    json=body,
    timeout=10,
)
if not response.is_success:
    raise RuntimeError(f"Request failed: {response.status_code} {response.text}")
```

Here `body` is a dictionary holding the approval's fields, such as `client_id`, `scope`, and `user_profile_id`. Creating the user profile itself does use the SDK, through `client.user_profiles.create`.